**Who can stop URL content from loading, and where?**

Your self-hosted Claude Managed Agents server's own web and MCP settings can't keep the Claude API from loading linked images and documents. To block them, find out which organization the server's Developer API key belongs to and ask an admin of that organization for help. Consider the other applications there too, since they all fall under the same change. The admin makes it in the Claude Console by turning off images and PDFs by URL.